**I assumed that switching Claude Code to fullscreen restarts everything from scratch. Do I lose my chat, my model choice and my launch flags?**

You don't. `/tui fullscreen` does relaunch Claude Code into fullscreen rendering (a research preview), but the new process inherits:

- the conversation as shown on screen
- your permission mode and effort level
- the model you most recently chose with `/model`
- rules given through `--allowed-tools` or `--disallowed-tools`
- the `--agent`, `--agents`, `--append-system-prompt` and `--system-prompt-snapshot` flags
- a `--chrome` or `--no-chrome` flag, so Chrome integration stays on or off as you launched it

Some restrictions can't be handed over, such as a `--system-prompt` replacement or a `--tools` allowlist. With one of those in place, Claude Code refuses to relaunch.